A marketing operations lead named Sofia has a freshly generated deck from Anthropic's Eval-Driven Agent Development workshop, where a Claude Managed Agent builds presentations. She would like to look at each slide as a picture, and she is also curious about which part of the code measures how the file is put together.

The workshop treats these as two jobs. To get images, she runs:

```bash
npm run render -- technology
```

This renders the deck for the `technology` task to per-slide JPGs. The file `src/render.ts` does the pptx-to-JPG conversion via local Docker, which is why setup includes building the LibreOffice image with `docker build -t cwc-pptx-render .` on her machine.

The second job belongs to `src/parse-pptx.ts`, which takes the pptx and extracts structural metrics from it. Both files start from the same deck: `render.ts` produces pictures and `parse-pptx.ts` produces measurements.